**Q: I'm new to packaging Windows software. For an x64 build of my Zoom Meeting SDK app, where do the Visual C++ runtime files go, and do I leave the SDK's folders as they came?**

One folder has to be removed first. For x64, which the Zoom plugin's deployment guide in Anthropic's knowledge-work-plugins repository calls the most common architecture, the order is to remove the `bin/aomhost` directory and then copy the Microsoft Visual C++ (VC++) runtime DLLs to the same directory as the SDK DLLs. Files such as `vcruntime140.dll`, `msvcp140.dll` and `ucrtbase.dll` therefore end up next to the Zoom SDK's own DLLs. The 32-bit x86 build is handled differently, since it keeps `bin/aomhost`.